An engineer has been handed a sizable server project with no teammates assigned. She wonders whether anyone has shipped something comparable alone with an AI coding tool.

Tamai Ayumi, a Staff Software Engineer at the Japanese financial software company Money Forward, did. Anthropic's case study reports that Tamai built the entire Money Forward Cloud MCP Server solo in three months using Claude Code.

Tamai described the division of labor directly: "I built Money Forward's entire MCP Server in three months using Claude Code. It implemented my plans and reviewed code—essentially acting as my only colleague on the project. I couldn't have done it without Claude Code."

By that account, the plans came from the engineer, while Claude Code handled two jobs: implementing those plans and reviewing code.